**Q: One of my vendors sends a monthly statement listing everything I owe them. Can't Claude just enter the bills straight from that with the Small Business plugin's ap-processor skill? Seems faster.**

No, the skill rules that out. In Anthropic's ap-processor skill, a vendor statement, meaning a list of the vendor's open invoices, is a reconciliation tool and not a bill. The skill tells Claude to use a statement to find missing invoices and never to create entries from it. So the statement is useful for spotting an invoice that didn't make it into your intake, but it is not the document an entry gets built from.